Can an agent on `claude-mythos-preview` skip resending its history each turn? It can, and the same holds for `claude-mythos-5`, `claude-mythos-5-1` and `claude-mythos-5-2`. On the Fable side, the answer is yes for `claude-fable-5`, `claude-fable-5-1` and `claude-fable-5-2`. All seven accept the `thread` parameter with the `message-threads-2026-08-12` beta header, which makes them the Fable and Mythos models supported by message threads in the Claude Messages API.